Preparing a lecture on office automation, a business school instructor asks why an AI company would let its assistant operate web pages when that carries known risks.

Anthropic gave its reasoning when it announced the Claude in Chrome pilot on August 25, 2025. The company said it views browser-using AI as inevitable. So much work happens in browsers, it argued, that giving Claude the ability to see what a user is looking at, click buttons and fill forms would make it substantially more useful. After months of connecting Claude to calendars, documents and other software, Anthropic called the browser the next logical step. It also acknowledged that browser-using AI brings safety and security challenges that need stronger safeguards, and it described that work as especially urgent because browser-using agents powered by frontier models were already emerging.